Sites, visitors, form submissions, artifacts and documents all appear in the tool names of one Claude marketplace plugin. Four names refer to sites: `ploy_sites`, `ploy_site_status`, `ploy_site_publish` and `ploy_site_publish_status`. Others are `ploy_visitors`, `ploy_form_submissions`, the pair `ploy_artifact` and `ploy_artifacts`, the pair `ploy_document` and `ploy_documents`, and `ploydb_column`. These eleven are part of a longer tool list for the Ploy plugin, from the AI marketing platform of the same name.